An eSIM purchase that starts with an AI agent can end with the agent or with the user. When the agent carries it through, it searches for a plan, creates a checkout session, and pays with Shared Payment Tokens, abbreviated SPT, by way of Stripe's agentic commerce infrastructure. The other option sends the user to the store's own website to check out directly. Both routes belong to the Saily MCP server, the Claude marketplace plugin for Saily's travel data plans.